**Anthropic git proxy (Claude Code self-hosted runners)**

The Anthropic git proxy, also called Anthropic-managed git, is an option for runners in Claude Code self-hosted environments, which are in public beta on Team and Enterprise plans. A runner is the process you deploy in your own network to run cloud sessions. With the proxy on, the runner asks Anthropic to serve git for its sessions, so its image needs no SSH keys, credential helper, `.netrc`, or other git credentials for the session itself. When Anthropic serves a user's session, the runner's clone and the session's fetches and pushes go through Anthropic, which uses the GitHub OAuth token stored for the session's creator.